**Clear losers: the two grounds for elimination**

"Clear loser" names a configuration (a model, effort and thinking combination) that a Claude API latency sweep removes after its quick first pass. There are two grounds. The first is quality under the bar by more than the margin written into the decision rules in advance. The second is being slower than another configuration by more than the noise, with no better quality and no lower cost. A configuration meeting neither ground is not dropped as a loser.